**OpenTelemetry export in the Claude Agent SDK**

OpenTelemetry (OTel) is how the Claude Agent SDK handles observability: the SDK is OTel-native. Its export plugs into an observability stack that a team already runs, such as Grafana, Datadog or Honeycomb. For an app migrating from the OpenAI Agents SDK, this export takes the place of that SDK's built-in tracing dashboard.